The `effortLevel` key of `applyFlagSettings()` in the TypeScript Agent SDK (streaming input mode only) changes a running session's effort level by the next turn. Ordinarily the new level applies from Claude Code's next call to the model. Where changing effort keeps the prompt cache, as on Claude Opus 5.5 with an API key or a Claude subscription, expect the level to apply on the next turn instead.

```typescript
// q is the Query object returned by query()
await q.applyFlagSettings({ effortLevel: "xhigh" });
```